**Narrowing an API key listing to one Workspace**

To look at the API keys for a single Workspace instead of the wider organization, filter the listing by that Workspace's ID. In the Claude API, the listing comes from `GET /v1/organizations/api_keys`, the List API Keys endpoint. The filter is optional, takes one string rather than an array, and goes in the query string under the name `workspace_id`.